A membership secretary at a rowing club wants to see who is on the juniors' mailing list and check one parent's record. She would like to ask in everyday language instead of clicking through screens.

The club keeps its contacts in Brevo, and the Brevo plugin in the Claude marketplace lets Claude look up contacts and explore audience segments in plain language. Eight of the plugin's tools concern contacts and audience:

- `contacts_get_contacts`
- `contacts_get_contact_info`
- `contacts_get_contact_stats`
- `attributes_get_attributes`
- `lists_get_lists`
- `lists_get_list`
- `contact_import_export_get_contacts_from_list`
- `segments_get_segments`

Going by the names, `contact_import_export_get_contacts_from_list` matches her question about who is on a list, and `contacts_get_contact_info` matches her question about one person. All eight have "get" in their names. The secretary connects Brevo to Claude and types her questions in the conversation.